**SDK client for Claude Models on Google Cloud (Anthropic managed) errors out. Credentials and project are fine, but I never set a workspace. Required?**

For calls such as Messages, yes. The client (in beta) takes the workspace ID from the value you pass at creation or from `ANTHROPIC_GOOGLE_CLOUD_WORKSPACE_ID`, and it raises an error when the ID is unset, unless you set the base URL. Find the ID in the Claude Console under **Settings > Workspaces**; it starts with `wrkspc_`.

```bash
export ANTHROPIC_GOOGLE_CLOUD_WORKSPACE_ID="wrkspc_01AbCdEf23GhIj"
```

Three groups of routes work without a workspace ID: organization-level routes under `/v1/organizations/`, user profile routes under `/v1/user_profiles`, and the routes under `/v1/compliance/`.